An existing Azure key tagged `env=prod` is about to be reused for a language-learning flashcard generator built on Claude Platform, and a cleanup script at the company relies on that label. Preparing a key that already exists for customer-managed encryption keys (CMEK) takes one command in the Azure CLI or Cloud Shell, and that command overwrites the tags on the key's current version. The developer therefore repeats `env=prod` as a `name=value` pair beside the organization tag:

```bash
az keyvault key set-attributes \
  --vault-name <your-vault-name> \
  --name <your-key-name> \
  --ops wrapKey unwrapKey \
  --tags env=prod anthropic-org-<ORGANIZATION_UUID>=true
```

`<ORGANIZATION_UUID>` is the Anthropic organization ID in lowercase. The `--ops` flag also limits the Azure Key Vault key to `wrapKey` and `unwrapKey`. Anthropic's service principal and its role assignment are still needed afterward.